**Q: Zoom's Meeting SDK for Linux is a JavaScript library I drop into a web page, right?**

No. The Linux guide in the Zoom plugin for Claude (a partner-built plugin in the anthropics/knowledge-work-plugins repository) describes the Zoom Meeting SDK for Linux as a C++ native SDK. The guide names three things it is designed for. The first is headless meeting bots, meaning programs that join meetings without a UI. The second is raw media access, which means capturing and sending audio and video streams. The third is server-side automation, which the guide ties to scalable meeting integrations. Working with it means writing and compiling C++ code.